agentpolicy, the tool in the openshell-policy quickstart (anthropics/claude-quickstarts), leaves several rule shapes for a person under OpenShell 0.1.2. The prover answers `unsupported` for `enforcement: audit`, no enforcement, and `tls: skip`. It passes `allowed_ips`, which still goes to a person. Rules on query parameters and GraphQL, MCP or JSON-RPC options are `unsupported` or not translated. A path with a wildcard in the middle, such as `/repos/*/x/**` against a wildcard ceiling, may time out; agentpolicy tries again first. `credential_binding` is not checked and not used.